A technical writer has published a collection of skills in her own repository, with no manifest file, and wants it listed in a Claude plugin marketplace. She expects CI to reject it for the missing file.

Step 30 (cli-external) of the `validate-plugins` action in anthropics/claude-plugins-community handles her case. The step clones each external plugin at its pinned SHA and then takes one of two paths. When an entry ships a `plugin.json`, the step runs `claude plugin validate` against it, exactly as strictly as the CLI, so extra keys fail. When an entry is marked `strict:false`, meaning skills-only, and has no `plugin.json`, the step synthesizes a minimal manifest that mirrors how the marketplace loads such entries and validates that instead.

Her entry avoids a missing-manifest failure provided it is marked `strict:false`.